**Input tokens dominate our Claude API spend, and our system prompt is short. Where else could the bulk be getting in?**

Check three places in the code. One is reference material: see whether documentation or a manual, such as a product handbook, is inlined into every request. Another is media: see whether images, PDFs or large files enter the context at full size. The third is the agent loop, if you have one. Count how many turns deep it goes, and check whether bulky tool results accumulate across those turns. Note each finding in your cost profile, since the levers that pay depend on the shape of your workload.